**Can I hardcode a single expected origin in my Access Transparency log verifier and use it for every sibling org under our parent?**

No, because siblings don't share one. The origin is the fixed string that identifies an Access Transparency transparency log (beta), and each child organization has its own log with its own origin, even under a common parent. The string is built from the organization's UUID:

```
axt.anthropic.com/<your organization UUID>
```

Store one expected origin per child in your configuration, or build it from that child's UUID. The value never changes for the life of the organization. A parent-organization key that reads several enrolled children through the Compliance API's `organization_id` parameter reaches a different log, with a different origin, for each child.